**My debate artifact popped up a request to use Claude. Did something break? Should I allow it?**

Nothing broke. The first time an artifact (an interactive tool Claude builds) uses Claude, you see a request and choose whether to allow it. The decision is yours. Allowing it lets the artifact draw on Claude's reasoning. For a debate simulator, that permission is what lets the tool generate counterarguments and evaluate your responses in real time, all within the tool itself. If you want live pushback and live scoring from your simulator, allow the request.